**Decision guide: which update type matches a product setting?**

In the Compliance API activity feed (`GET /v1/compliance/activities`), changes to organization settings arrive as `claude_organization_settings_updated` activities. The `updates` array inside each activity has entries whose `type` names the changed setting. Use the questions below to pick the type to look for. Every type on this page reports `current_value` and `previous_value` as optional booleans or null.

**Was memory switched on or off for the organization?** Look for `enabled_saffron`. Searching the type names for the word "memory" will not find this entry.

**Was the Claude Code cloud sessions setting changed?** The type is `claude_code_web_enabled`. The identifier says "web", while the setting that it records is cloud sessions.

**Was a Claude Code Desktop permission mode setting changed?** There are two types, one for each mode. Bypass-permissions mode appears as `claude_code_desktop_bypass_permissions_enabled`. Auto-permissions mode appears as `claude_code_desktop_auto_permissions_enabled`.

**Was the skills setting in Claude.ai changed?** Match on `skills_enabled`.

**Was the Claude API in Artifacts setting changed?** Match on `claude_api_in_artifacts_enabled`.

**Was a completion feedback setting changed?** First decide which product is meant, because the feed records each one under its own type.

| Product | Update type |
|---|---|
| Workbench | `workbench_completion_feedback_enabled` |
| Claude.ai | `claude_ai_completion_feedback_enabled` |

A check that watches only one of these two feedback types misses changes to the other product's setting. To cover completion feedback in both the Workbench and Claude.ai, match on both identifiers.